**Why an embedded site has to allow two origins**

A browser checks a framed site's framing rule against each frame above it. For a website inside an MCP App view in Claude, that means both the connector's sandbox host (the host serving the view) and `https://claude.ai` need permission. If a site that restricts framing names just one of them, it doesn't load. The site's response should carry a header like this one, with the connector's actual sandbox host swapped in:

```text
Content-Security-Policy: frame-ancestors https://c3d80a4ed901ee05b21755a88273b4a4.claudemcpcontent.com https://claude.ai
```

The directive holding both origins is `frame-ancestors`.